# What a Benchmark Covers and What the Prompt Must Add: Claude Sonnet 5.6 for a Recipe Newsletter

An editor localizing a recipe newsletter with Claude Sonnet 5.6 can draw on two kinds of knowledge: published measurements and prompting practice.

**The measurements.** Claude's multilingual figures come from Global-MMLU, which takes the MMLU (Massive Multitask Language Understanding) test set into 42 languages. The scores are zero-shot and were produced with adaptive thinking at the `max` effort level. Unanswered questions and those blocked by safety classifiers are excluded, never more than 1.7 percent for a given score.

For Claude Sonnet 5.6, every listed non-English language but two lands in a band from 98.0% (Bengali) to 99.2% (Spanish) of the model's own English score. The two outside it are Swahili at 97.7% and Yoruba at 95.0%. These values compare languages within Sonnet 5.6 only. They do not rank it against other Claude models, and differences under about 1 percentage point are within measurement noise.

**The practice.** How the newsletter's text is prepared is up to the editor.

- *Script.* Reader letters in Bengali, Hindi or Arabic should be submitted in their native scripts. Transliteration, such as Hindi spelled in Latin letters, should be avoided, since native script gives optimal results.
- *Culture and region.* Effective communication often needs more than pure translation. An edition for readers in Brazil and one for readers in Japan call for regional awareness, so the editor considers each audience's context when writing the prompt.
- *General technique.* Anthropic's prompt engineering guidance holds for multilingual work as well and can improve output quality further.